**Q: What gets recorded at the end of a grow-pipeline run, and where does it go if there's no CRM?**

Step 4 of `grow-pipeline`, in Anthropic's Small Business plugin, runs the `crm-autopilot` skill in log mode. Its input is every touch that was sent or drafted, with who, when, and where it sits in the sequence. It logs activity against the right contact and deal, puts a next step with a date on every open row, and surfaces the quiet prospects for the next pass.

With no CRM, the log goes to a lightweight spreadsheet so the next run knows who was already contacted. The skill calls contacting someone twice with the same opener "a visible, avoidable mistake."